Microsoft Teams remains read-only for Claude, even in an organization that has switched on write tools for email, calendars, mailbox settings and OneDrive or SharePoint files. Reading and searching, meanwhile, work the same way they did before writing was added. Both points describe the update that brought write tools to the Microsoft 365 connector for Claude.